A quick way to try a regex against sample text is this Python one-liner:

```bash
python3 -c "import re; print(re.search('your_pattern', 'test_text'))"
```

It serves one of three checks for a hook that never fires: confirming that the pattern is valid regex. The other two are verifying `enabled: true` in the frontmatter and making sure the rule file sits in `.claude/`. This advice comes from the troubleshooting help of the hookify plugin.